An auction house's developer has an agent that fills in lot descriptions, and her capture code saves big bitmap files to disk. She needs to know what to hand back when Claude calls `screenshot` in the computer use toolset (`computer_toolset_20260801`) on the Claude API.

The image should be a PNG or JPEG encoded as base64, returned inside a `tool_result` block:

```json
{
  "type": "tool_result",
  "tool_use_id": "toolu_01A09q90qw90lq917835lq9",
  "toolset_name": "computer",
  "content": [
    {
      "type": "image",
      "source": {
        "type": "base64",
        "media_type": "image/png",
        "data": "<base64 PNG data>"
      }
    }
  ]
}
```

Because her files are large, compression is worth considering, as it can improve performance. She should also supply relevant metadata with each capture, such as a timestamp or the display state. Whatever the format, the image has to fit the model's size limits before it is sent, since the API rejects oversized ones.